Leading your own witness through closed questions is usually improper and undercuts credibility with the factfinder, according to Anthropic's claude-for-legal litigation-legal plugin. The recommended alternative is to ask open questions, as on direct examination, so that the story comes from the witness. Claude is given this guidance in the `deposition-prep` skill, under the witness posture labeled "Friendly / your own," when it drafts a deposition outline.